Before an Okta-authenticated workload can call the Claude API, it needs access to two destinations: Okta's `/v1/token` endpoint, to request a token, and `api.anthropic.com`. Someone must also hold Claude Console permission to create the service account, federation issuer and federation rule in the Anthropic organization. On the Okta side, custom authorization servers depend on API Access Management, so that feature has to be enabled. Together these are the prerequisites for Workload Identity Federation (WIF) with Okta.